Grace administers the Zoom account for an architecture practice. A contractor building a bot to capture unprocessed sound and video from design meetings emails her: there is a setting on her side that has to be switched on, and could she find it?

The setting is the Raw Data entitlement. The Meeting SDK Bot (Linux) guide in the partner-built Zoom plugin for Claude lists it as a prerequisite for a Meeting SDK bot, which is a bot that joins as a visible participant and accesses raw audio and video data. The guide gives its location as Admin → Account Settings → Meeting → "Allow access to raw data". Grace follows that path and enables the option. It is one item on the guide's prerequisite list, which also includes the SDK version, SDK credentials, an OAuth app and REST API scopes.